**Q: We're an integration platform fronting a large number of MCP webhook subscriptions. Is there a way to declare consent once so servers don't need to send us challenge POSTs?**

Yes, publish a well-known document. In the MCP Events extension (SEP-3415, 2026-10-05), the callback URL's `https` origin can serve `/.well-known/mcp-webhook-receiver.json`, which declares the path prefixes under that origin that accept MCP webhook deliveries:

```json
{"receivers": ["/hooks/"]}
```

A callback URL covered by the document is verified with no challenge POST, because control of the origin stands in as proof of intent. It works as a standing, self-serve allowlist for receivers that can publish same-origin static content, typically gateways and integration platforms. Receivers that cannot publish on their delivery origin use the verification handshake, a server-configured allowlist or out-of-band verification.